**`order_by` and `order` on List Academy Enrollments**

`order_by` and `order` are the sorting parameters of List Academy Enrollments, the beta Claude API endpoint that returns members' Claude Academy enrollments. `order_by` picks the timestamp field: `created_at` (the default) or `updated_at`. `order` picks the direction: `desc` (the default, newest first) or `asc`. When enrollments have the same timestamp, they are sorted by `id`. The endpoint is for Claude Enterprise organizations only, which excludes Claude Platform (Claude Console) organizations, and it is unavailable when HIPAA readiness is enabled.

```bash
curl "https://api.anthropic.com/v1/organizations/academy/enrollments?order_by=updated_at&order=asc" \
    -H 'anthropic-version: 2026-10-21' \
    -H "Authorization: Bearer $ANTHROPIC_API_KEY"
```